**Which file formats can Claude Cowork read?**

Anthropic lists these types, alongside code files, as ones Claude Cowork can understand:

- Documents and text: `.docx`, `.doc`, `.pdf`, `.txt`, `.md`, `.html`, `.json`, `.csv`, `.tsv`
- Excel spreadsheets: `.xlsx`, `.xls`, `.xlsm`
- PowerPoint presentations: `.pptx`, `.ppt`
- Images: common formats like `.png`, `.jpg`, `.jpeg`, `.gif`, `.svg`, `.webp`
- Data and config: `.yaml`, `.yml`, `.xml`, `.toml`
- Jupyter notebooks: `.ipynb`

For a format that isn't listed, you can use plugins to view additional files. A plugin bundles tools, knowledge and workflows into a single install.